Later dates are deadlines that Anthropic may give a Claude Platform vendor for a specific model. Where customers apply to Anthropic for zero data retention (ZDR), such a date sets when that model's traffic must be separated between a ZDR workspace and a 30-day-retention workspace. The vendor can use the model with ZDR before the date by accepting the Platform Zero Data Retention terms. Other models covered by those terms get no extra time: their traffic has to be separated before acceptance.